**Q: When I uninstall a Claude Code plugin, how do I also get rid of the dependencies it pulled in? This will run in CI.**

Pass `--prune` to `claude plugin uninstall`. It additionally removes auto-installed dependencies that no remaining plugin needs.

Pruning asks for confirmation, and `-y` (or `--yes`) skips that prompt. When stdin or stdout isn't a TTY, `-y` is required alongside `--prune`, so include it if your CI job runs without a terminal:

```bash
claude plugin uninstall formatter@my-marketplace --prune -y
```

One limit matters for scripts: `--json` can't be combined with `--prune`, so you can't get the JSON result object from a pruning run. The exit code is still available, `0` for success and `1` for failure.